**An esports team brainstorms three ways to authenticate**

Bracket updates for an esports league come from code in a `limited` cloud sandbox on Claude Managed Agents (beta). Facing restricted Claude API calls, the team proposes three substitutes for its API key, and none of them works.

- A Claude API access token fails in the same cases as an API key.
- Any other Claude credential from a sponsor's organization, which is not the session's organization, fails on every listed call.
- A self-hosted worker started inside the sandbox sends its tool results as session events, so it hits the session-events error: 400 for the session's organization, 400 or 403 for another.

The fix is moving the listed calls out of the sandbox. The team should do so even where a call succeeds now, because most errors arrive in stages from December 14, 2026.